**Q: Install command for Zoom's prebuilt video UI? Any dependencies?**

Two npm commands are needed, according to the partner-built Zoom plugin for Claude. The first installs the Zoom Video SDK UI Toolkit, which is Zoom's package of ready-made video conferencing components. The second installs React 18, which the plugin's guide labels a required peer dependency:

```bash
npm install @zoom/videosdk-zoom-ui-toolkit
npm install react@18 react-dom@18  # Required peer dependency
```

The package name is `@zoom/videosdk-zoom-ui-toolkit`. Both `react` and `react-dom` are installed at version 18 by way of the `@18` suffix. Installation is the first of the guide's three implementation steps, followed by server-side JWT generation and frontend integration.